**Q: My understanding is that with dynamic filtering, I have to write the filtering script myself and hand it to Claude's web search tool. Correct?**

A: No, the code is produced automatically. In the versions released on February 17, 2026, Anthropic's web search and web fetch tools write and execute code on their own to post-process query results. With Claude Sonnet 4.6 or Opus 4.6, this means the model does not reason over full HTML files. It filters the search results first, keeps only what is relevant, discards the rest, and then loads the remainder into context. That step of trimming results with code before they enter the context window is what Anthropic calls dynamic filtering.